**Vulnerabilities detected by claude-code-security-review: injection to input validation**

The claude-code-security-review GitHub Action, according to its README, detects these categories among others. Injection attacks cover SQL, command, LDAP, XPath and NoSQL injection, plus XXE. Authentication and authorization flaws cover broken authentication, privilege escalation, insecure direct object references, bypass logic and session flaws. Data exposure covers hardcoded secrets, sensitive data logging, information disclosure and PII handling violations. Cryptographic issues cover weak algorithms, improper key management and insecure random number generation. Input validation covers missing validation, improper sanitization and buffer overflows.